**The "product" route prompt in "Basic workflows"**

The "product" route prompt belongs to the Python routing example of the Claude Cookbook recipe "Basic workflows" (December 19, 2024), where each support ticket is answered by one of four specialized prompts. It assigns the role with "You are a product specialist." and, after guideline 1 on opening words, instructs:

```
2. Focus on feature education and best practices
3. Include specific examples of usage
4. Link to relevant documentation sections
5. Suggest related features that might help

Be educational and encouraging in tone.
```

The recipe's code demonstrates core concepts and is not intended as production code.